A programming bootcamp is adding a tutor on `claude-opus-5-6` that runs a student's test suite, which takes 4 minutes. The instructor building it wants to know what the tutor does at each step, so that the interface shows more than a spinner.

Using async tools on the Claude Messages API, with `run_tests` and the wait tool declared in `tools`, the flow takes three requests:

1. The application sends the student's task. Claude calls `run_tests`.
2. The application immediately sends a result with `status: "running"`. Claude says that the tests are running, then calls `wait`.
3. Four minutes later, the application sends a result for `wait` and a second `run_tests` result, such as `227 passed, 1 failed: test_login`. Claude reports which test failed.

No request is open between steps 2 and 3. After request 2, Claude may instead call other tools or end its turn.